**Choosing the model and speed for a dream**

One model does all the work of a dream, which is an asynchronous Claude API job that reorganizes a memory store using past sessions. Speed is not a real choice here: `"fast"` appears in the schema, but only the default `"standard"` is accepted. A bare ID string is enough in the request, and the reply converts it to object form. The object form can be sent too, with an `id` of 1 to 256 characters and optional `speed`. All of this is set through `model` on the beta endpoint `POST /v1/dreams`.

```json
"model": "YOUR_MODEL_ID"
```

Replace the placeholder with a supported model's ID.